With both defaults in place, a review summary in an Enterprise Frontier Safeguards (EFS) S3 bucket expires after 28 days rather than 2555, because summaries follow whichever period is shorter, theirs under `ReviewExpiryDays` or the one for transcripts. Expiry is followed by 3 further days as a noncurrent version. S3 pushes every step to the next midnight UTC and deletes in the background, so files may be gone later than the arithmetic suggests. The 28 comes from `TranscriptsExpiryDays`, which accepts 1 to 28 and is changed only when Anthropic supplies a different number.